**Controlling comments, artifacts and scan scope**

To keep certain directories out of a scan by the claude-code-security-review GitHub Action, list them, separated by commas, in the optional input `exclude-directories`, which has no default value. Commenting findings on pull requests and uploading results as artifacts are both on unless changed. The optional switches for them are `comment-pr` and `upload-results`, each with the default `true`:

```yaml
comment-pr: true
upload-results: true
```